Running `ant auth status` in the Anthropic CLI, once a login has taken place, shows the UUID of the organization. That UUID is the value that the Anthropic Terraform provider (beta) expects for `organization_id`, which is required on the Claude API.

```sh
ant auth login
ant auth status
```

Someone who prefers the browser finds the same ID in the Claude Console, on the Organization settings page.